**Why the category decides whether a retry happens on the server**

Some refused Claude API requests get picked up by a second model while others, sent with identical settings, come back with `stop_reason` still at `refusal`. The difference can be the value in `stop_details.category`. A request may fall in a category that is never retried on the server, or in one for which the `"default"` setting has no recommended model. Both limits belong to server-side fallback, so an application using it still needs code that handles refusals.